# Two routes to structured data from Claude in OpenAI-style code

Developers who use Chat Completions tend to get JSON in one of two ways: they force a function call and read its arguments, or they set `response_format`. Anthropic's OpenAI SDK compatibility layer supports the two patterns unevenly. Consider a job that turns meeting notes into a list of action items.

## Route A: a forced tool call

The tool's `name`, `description` and `parameters` reach Claude, whether they are declared under `tools` or under `functions`, which OpenAI has deprecated in favor of `tools`. The surrounding fields are fully supported: `parallel_tool_calls`, the assistant message's `tool_calls` and `function_call`, and the tool message's `tool_call_id`.

Two parts of the pattern break. The layer ignores `strict` on a tool definition, so the arguments are not guaranteed to follow the schema. On some models, forcing the call with a `tool_choice` of `"required"` or a named function returns a 400 error, and `"auto"` is the value to use there.

## Route B: `response_format`

Exactly one form is accepted: `json_schema` with `strict: true`. The JSON Schema limitations of structured outputs apply to the schema. Choosing `json_object` or `text` returns a 400 error.

Placement of explanatory text matters. A note such as "Each item has an owner and a due date" is ignored in `response_format.json_schema.description`. Put it in a `description` inside `schema`.

## Choosing

| Need | Use |
| --- | --- |
| A JSON reply while testing through the layer | Route B |
| Claude deciding when to call your code | Tools with `"auto"` |
| Strictly validated tool arguments | Structured outputs on the native Claude API |